**Prompt caching cut my bill but not my latency**

*Our Claude API costs fell a lot after we added caching, yet our timings look identical. Everyone says caching is faster. Did I break something?*

Not necessarily. The time that prompt caching saves grows with the amount of the prompt that is cached. With a long cached prefix (the repeated opening of the prompt), the saving can be large. With a short prompt, it can be too small to measure even while the cost saving is large. Confirm in your usage data that cache reads are happening. If they are and the measured seconds still don't move, caching isn't a latency lever for this workload. Whether you keep it is then a question of cost, and speed has to come from other changes.